Amazon Bedrock names Claude Mythos 5 with an `anthropic.` prefix, and it is the only one of the model's five platforms that does so. The IDs, usable by verified organizations only, are these:

```
Amazon Bedrock                                      anthropic.claude-mythos-5
Claude API                                          claude-mythos-5
Microsoft Foundry                                   claude-mythos-5
Claude Models on Google Cloud (Google managed)      claude-mythos-5
Claude Models on Google Cloud (Anthropic managed)   claude-mythos-5
```

A developer therefore needs one string for Bedrock and a second string for everything else.